A solo founder runs an automated coding job overnight and wants a dollar ceiling on it. Separately, he keeps personal shortcuts for his assistant in a folder that git is told to ignore, and on an older version they never appeared.

Claude Code 2.0.28 dealt with both. For the ceiling, the release added this flag to the SDK:

```
--max-budget-usd
```

As the name indicates, it takes a maximum budget in US dollars.

For the missing shortcuts, 2.0.28 changed discovery, the step in which Claude Code finds a user's customizations. Discovery of custom slash commands, subagents and output styles no longer respects .gitignore from that version. A custom slash command listed in .gitignore is therefore no longer passed over for that reason, and the same holds for his subagents and output styles.